Procurement at a construction firm has handed the developer a list of seven ways to reach Claude. He is building a bid-preparation agent on Managed Agents, and he needs to see each agent turn and tool use on a timeline when a bid comes out wrong. Which options keep that visibility?

The feature he needs is OpenTelemetry tracing, which records requests as traces made of steps called spans, including a turn span for each agent turn. For Managed Agents, it is listed as available on three platforms only, each on all models: the Claude API, Claude Platform on AWS, and Claude Models on Google Cloud (Anthropic managed). The other four, namely Amazon Bedrock, Amazon Bedrock (bedrock-runtime), Claude Models on Google Cloud (Google managed), and Microsoft Foundry, list OpenTelemetry support for the Messages API only.